`${CLAUDE_PLUGIN_ROOT}` is the variable that Anthropic's plugin-dev hook-development skill says to use for all file references in a Claude Code plugin's hooks. This is step five of the skill's implementation workflow. A command hook, which executes a bash command, refers to its script this way:

```json
{
  "type": "command",
  "command": "bash ${CLAUDE_PLUGIN_ROOT}/scripts/validate.sh",
  "timeout": 60
}
```